**`_deny_response()` in `src/security.py`**

`_deny_response()` is the function that security hooks use to deny an action in Anthropic's Long-Horizon Coding Agent Demo, an archived repository built for AWS re:Invent 2025. It is defined in `src/security.py` and returns a structured dict. The Claude SDK presents that dict back to the agent as an error message, which allows the agent to try a different approach. The project's onboarding guide also lists the function among its shared utilities as the standardized format for hook denials.